**Claude API cache diagnostics gave me `previous_message_not_found`. So the missing message is what broke my prompt cache?**

That result says nothing about your cache. Cache diagnostics, on platforms that offer it, compares a request against the earlier one identified by `previous_message_id`. Both `previous_message_not_found` and `unavailable` mean that no comparison was made.

For `previous_message_not_found` there are three typical causes: the previous request left out the `diagnostics` object, it ran in another workspace, or it is too old. The first is in your code's hands. Include `diagnostics` on every request, with `previous_message_id: null` on the opening call and the prior response's `id` on each later call. To see whether the cache was read, look at `usage.cache_read_input_tokens`.